**Blank string where the reply should be**

*After the switch to Claude Haiku 5.5, my logger sometimes records an empty value plus a `signature`. It grabs block zero of the response. What is it seeing?*

It's seeing a thinking block. Claude Haiku 5.5 runs adaptive thinking by default, so a Messages API response can open with thinking blocks, even when the request never set `thinking`. Pick content blocks by their `type` field, not by position. The emptiness is also expected: by default each thinking block has an empty `thinking` field and only a `signature`. If you want summarized thinking in your logs, as Claude Haiku 4.5 returns, request it:

```json
"thinking": {"type": "adaptive", "display": "summarized"}
```